# Code review: a Bash script that revokes a Claude API key

The script under review calls Revoke API Key, a beta organization endpoint of the Claude API:

```bash
curl -s -o /dev/null \
    https://api.anthropic.com/v1/organizations/api_keys/$API_KEY_ID/revoke \
    -X POST \
    -H 'Content-Length: 0' \
    -H 'anthropic-version: 2026-10-21' \
    -H "Authorization: Bearer $ANTHROPIC_API_KEY"
echo "revoked"
```

**What is right.** The request has the correct shape: a POST with an empty body, `Content-Length: 0`, and bearer authentication from `$ANTHROPIC_API_KEY`.

**Problem 1: no confirmation.** This endpoint switches a key off permanently, with no undo. A wrong value in `$API_KEY_ID` can't be corrected afterward, so the script should show the ID and ask first.

**Problem 2: the body is discarded.** The endpoint's two specific codes, `api_key_requester_unconfirmed` and `sandbox_egress_restricted`, share HTTP status 403. They are told apart by `error.details.error_code` in the response body, which `-o /dev/null` throws away.

**Problem 3: success is assumed.** The script prints "revoked" whatever happens, although a 5xx means that the key might still work and the request should be sent again. General HTTP errors are possible as well.

Suggested revision:

```bash
read -r -p "Permanently revoke $API_KEY_ID? (yes/no) " answer
[ "$answer" = "yes" ] || exit 1

code=$(curl -s -o body.json -w '%{http_code}' \
    https://api.anthropic.com/v1/organizations/api_keys/$API_KEY_ID/revoke \
    -X POST \
    -H 'Content-Length: 0' \
    -H 'anthropic-version: 2026-10-21' \
    -H "Authorization: Bearer $ANTHROPIC_API_KEY")

case $code in
  200) echo "revoked" ;;
  403) jq -r '.error.details.error_code' body.json ;;
  5??) echo "key might still work; send the request again" ;;
  *)   cat body.json ;;
esac
```